**My context meter reads the last item in `usage.iterations`. After a compaction it showed a few thousand tokens for a huge conversation. Is that a bug?**

The API is behaving as designed; the meter is reading the wrong entry. In the beta Messages API (`POST /v1/messages`), a `compaction` entry measures the compaction operation itself, which is the server-side request that summarizes the context being closed. It does not tell you how large that closed context was. A compaction that closes a context of about 200k tokens can report only a few thousand tokens.

Never derive the context window size from a `compaction` entry, even if it is the final item in the list. Find the last entry whose `type` is `message` and calculate from that one.